**I keep seeing the term "compaction block" in Claude API discussions. What is it, and where does it come from?**

A compaction block is the summary produced by the compaction feature. When a conversation nears the context window limit, its earlier context is summarized server-side, and that summary takes the form of a compaction block. Choose compaction for conversations you expect to reach or exceed the limit, such as a lengthy multi-step agent run. Two cautions apply. First, the way your application handles `response.content` is critical once compaction is in use, so review that part of your agent loop closely. Second, compaction acts within one session only, so it does not preserve state for future sessions; that is the role of memory.